**Haiku 4.5 in the advisor slot gives a 400**

*Tried `claude-haiku-4-5` as both the main model and the advisor for a cheap prototype. Rejected. What's the deal?*

`claude-haiku-4-5` can't be an advisor for any executor in the Claude API advisor tool (beta), itself included. It works only as the executor, meaning the request's top-level `model`.

In that role it has the widest choice. It and `claude-sonnet-4-6` accept all 17 advisor-capable models: Mythos and Fable (5.2, 5.1, 5), Opus (5.6, 5.5, 5, 4.8, 4.7, 4.6), Sonnet (5.6, 5.5, 5, 4.6) and Haiku 5.5. For your prototype, try:

```json
{"type": "advisor_20260301", "name": "advisor", "model": "claude-sonnet-4-6"}
```

Only those two executors accept `claude-sonnet-4-6` as advisor, so replace it if you change the main model.